Call-centre staff at a bicycle-hire firm read suggested answers while the customer waits on the line, and the suggestions lag behind the conversation. The tool runs Claude Opus 5.5 on Claude Models on Google Cloud (Anthropic managed), and its developer has been cutting prompts short to gain speed.

Fast mode fits this case, and this platform supports it on Claude Opus 5.5. It takes one field on a plain Messages request:

```json
"speed": "fast"
```

The `fast-mode-2026-02-01` beta flag stays out of the request. That flag goes with Claude Opus 5's research preview on the first-party Claude API, and Claude Opus 5.5 uses fast mode here without it.

Should the firm later rebuild the tool on Managed Agents, the model choice narrows: in Managed Agents on this platform, Claude Opus 5.5 is the only model with fast mode.